A release engineer at a game studio watches the GitHub merge queue build its own commit for a pull request. The approval check on that commit shows as passed under an unfamiliar title, and he wonders whether the queued code was assessed a second time.

It wasn't. Claude Approvals, which adds a check reporting who must approve a GitHub pull request according to the repository's policy file, doesn't evaluate the commits that a merge queue creates. It normally marks them as passed and titles the check **Stamped for merge queue**.

He should read that title as a stamp, not as a fresh evaluation against the policy. There is one exception to the usual result: if the pull request was last evaluated in observe mode, where the policy isn't enforced, the queue commit's check normally ends neutral, which GitHub also counts as passing.